**Test plan: thinking behavior in a support agent before release**

System under test: a tool-using agent on the Claude Messages API, running Claude Sonnet 5.6 with adaptive thinking, the mode in which Claude decides how much to reason before answering.

| # | Test | What to expect |
|---|---|---|
| 1 | Stream a hard request with `display` set to `"summarized"`. | On Claude Sonnet 5.6, as on Claude Opus 5.6, the summary shows up only after reasoning ends. The screen must look active before then. |
| 2 | Watch the status line while Claude thinks. | A thinking title, which is a short status line for this period, is displayed. |
| 3 | Watch the status line across several tool calls. | Progress updates are displayed: brief notes on what Claude found and what comes next, with the reasoning still hidden. |
| 4 | Send a hard request with a small `max_tokens`. | Thinking can consume the limit before the answer starts. Repeat with a larger limit, then with lower effort, the setting for how readily and deeply Claude thinks. |
| 5 | Change the thinking type midway through a conversation. | Cached messages miss. |
| 6 | Edit the system prompt, the tools or an earlier message, then continue. | Later thinking blocks can become invalid. |
| 7 | Force a tool call, then separately send a prefill. | Thinking is skipped or an error comes back. The agent must cope with both outcomes. |

For test 4, services in other languages set the same limit under another name. PHP uses `maxTokens`, Java uses `.maxTokens()`, and both C# and Go use `MaxTokens`.